**I'm new to embedding Zoom meetings on a website, and a colleague told me that virtual backgrounds and the big grid of participants need the same browser feature as HD video. Did she get that right?**

She did. The feature is SharedArrayBuffer, and the `zoom-meeting-sdk-web` skill in the partner-built Zoom plugin (in the `anthropics/knowledge-work-plugins` repository) states that the Zoom Meeting SDK for Web requires it for three HD features: 720p/1080p video, gallery view with 25 videos, and virtual backgrounds. The participant grid she meant is gallery view. The skill names missing SharedArrayBuffer headers as a common failure point when higher-end meeting features are expected, and it covers the HD video requirements and the COOP/COEP headers in its `concepts/sharedarraybuffer.md` document.